Over two years, several people have added history-handling code to an interior-design chat service, and nobody can list every place that alters earlier messages. The service builds its `messages` array itself and is about to adopt Claude Fable 5.2, where a `thinking` block fails with a 400 error if the `system` prompt, `tools` or messages before it changed.

A test session finds those edits before production traffic moves:

1. Run a session against `claude-fable-5-2`.
2. Send the beta header `thinking-binding-controls-2026-08-01`.
3. Set `prefix_mismatch_behavior: "drop_block"`, which drops affected blocks so the session continues.
4. Log `input_transformations`.
5. Fix every `prefix_binding_mismatch` entry.

The test isn't needed when Claude Code, claude.ai, Claude Managed Agents or the Claude Agent SDK manages the history. In production, `"drop_block"` is only a stopgap, since dropping blocks can raise output tokens.